# Worked example: one key per job on the Compliance API

An organization owner in a Claude Enterprise organization needs Compliance Access Keys, the claude.ai credentials for the Claude Compliance API, for two tools. One is an audit pipeline that reads the Activity Feed. The other is an eDiscovery tool that reads chats and files and never deletes them. The Compliance API is already enabled.

Signed in to claude.ai, she opens **API** under **Organization settings** (`claude.ai/admin-settings/api-access`), finds **Keys**, and clicks **Create key**. The organization's primary owner could do the same. After naming the key, she chooses among four scopes:

- `read:compliance_activities`
- `read:compliance_user_data`
- `delete:compliance_user_data`
- `read:compliance_org_data`

The audit pipeline reads nothing except the feed, so she selects `read:compliance_activities` alone and clicks **Create**. A secret beginning with `sk-ant-api01-` appears. She puts it in the secrets manager at once, since the full value will not be shown again.

For the eDiscovery tool she repeats the steps and selects `read:compliance_user_data`, which covers chats and files. By mistake she also selects `delete:compliance_user_data`, a scope that a tool which never deletes has no use for.

Removing the extra scope from the existing key is impossible, because scopes are fixed when a Compliance Access Key is created. The repair has a set order. She creates a third key with `read:compliance_user_data` only, stores its secret, points the eDiscovery tool at it, and then deletes the key that had the delete scope. Two keys remain, each with one scope.